A `server_tool_use` block in a Claude API response is a call to a tool that Anthropic runs, and it can be left pending in two ways. A `pause_turn` response can end on it before it has run, or a `tool_use` response can defer it because Claude also called one of your client tools. The timing is identical for both: the API executes the pending server tool at the start of the next request.